**Letting Claude follow a test run line by line**

Marcus, a QA engineer, has a long integration suite that prints one line per finished test. He wants his Python agent to respond to a failure when it is printed, and to stop watching once the suite is done.

In the Claude Agent SDK for Python, the `Monitor` tool does this through its `command` input. The value is a shell script that runs in the background. Each line the script writes to stdout reaches Claude as a separate event, and the watch ends when the script exits.

```python
{
    "command": "./run_integration_tests.sh",
    "description": "Integration test results",
}
```

Running in the background does not exempt the script from permission checks. When Monitor runs a command, the permission rules are the same ones that govern the `Bash` tool. Because Marcus supplies `command`, he leaves out `ws`, the WebSocket source: only one of the two is allowed.